**Storing grant-based MCP access in a vault with a REST request**

To have a self-hosted Claude Managed Agents server obtain an agent's token for `https://mcp.example.com/tickets`, send this JSON to `POST $ANTHROPIC_BASE_URL/v1/vaults/{vault_id}/credentials`:

```json
{"display_name": "Tickets", "auth": {"type": "wag", "mcp_server_url": "https://mcp.example.com/tickets", "scope": "tickets:read"}}
```

Include the headers `anthropic-version: 2026-10-21`, `anthropic-beta: managed-agents-2026-04-01,self-hosted-2026-12-01` and `content-type: application/json`. Authenticate with `x-api-key`, or with `Authorization: Bearer <token>` if you use single sign-on. The result is a `wag` credential, the type used by workload authorization grants, which are in beta.